**My understanding is that `/legal-clinic:status` just reads my case notes and starts writing. Is that the whole sequence?**

No, a configuration step comes first and a routing step comes last. The `status` skill of the legal-clinic plugin in anthropics/claude-for-legal tells Claude to begin by loading this file:

```
~/.claude/plugins/config/claude-for-legal/legal-clinic/CLAUDE.md
```

That config supplies the clinic's supervision style, its plain-language standards and its jurisdiction. Next, Claude is told to read the case notes for the facts and generate the summary for the audience you specified. Finally it applies supervision routing for that audience, under which client-facing and court-ready drafts usually flag.